The task-management skill in Anthropic's productivity plugin (repository anthropics/knowledge-work-plugins) is marked `user-invocable: false` in the frontmatter of its `SKILL.md` file. The same frontmatter carries a description that states when the skill should be referenced:

```
---
name: task-management
description: Simple task management using a shared TASKS.md file. Reference this when the user asks about their tasks, wants to add/complete tasks, or needs help tracking commitments.
user-invocable: false
---
```

Three situations are named there: questions about tasks, requests to add or complete tasks, and help with tracking commitments.